**Recipe: a one-letter answer about a picture, without a prefill**

This Python SDK recipe asks Claude Opus 5.6 a multiple-choice question about an image. On Claude 4.5 and earlier models, a final `assistant` message such as `The answer is (`, known as a prefill, could make the letter come first. Claude Opus 5.6 rejects a prefill with a 400 error, so the recipe drops that message and asks in the system prompt for only the letter.

```python
import anthropic

message = anthropic.Anthropic().messages.create(
    model="claude-opus-5-6",
    max_tokens=1024,
    system="Reply with only the letter of the correct option.",
    messages=[
        {
            "role": "user",
            "content": [
                {
                    "type": "image",
                    "source": {
                        "type": "url",
                        "url": "https://platform.claude.com/docs/images/vision-example.jpg",
                    },
                },
                {"type": "text", "text": "Is this (A) a photograph or (B) a drawing?"},
            ],
        }
    ],
)
letter = next(block.text for block in message.content if block.type == "text").strip()
if letter not in ("A", "B"):
    raise ValueError(f"Unexpected reply: {letter}")
```

Notes on the ingredients:

- **Content array.** Claude reads images and text alike, so the `image` block and the question's `text` block sit in the same `user` message. With a `url` source, the script neither downloads nor encodes anything.
- **Token limit.** `max_tokens` has to cover the whole response. Thinking is always on for Claude Opus 5.6, and thinking tokens count toward the limit, as they do on models where thinking is on by default.
- **Reading the reply.** A `thinking` block may come ahead of the `text` block, so the code picks by type. The letter stands alone and is never appended to old prefill text.
- **Final check.** A `system` instruction, unlike a prefill, doesn't guarantee how the response starts, which is the reason for the `if` test.